An on-call engineer at an online retailer notices that traces stopped reaching one of the team's dashboards. He wants to know whether a teammate switched the export off or whether it was switched off automatically.

The `state` attribute of an Anthropic telemetry destination says whether the destination receives deliveries. In the `anthropic_beta_telemetry_destinations` data source of the public beta Anthropic Terraform provider, `state` has two nested attributes, `enabled` and `disabled`.

For a disabled destination, the read-only `disabled.reason` says whether a caller or the API disabled it and, when the API did, why. Its nested attributes are `caller`, `invalid_address`, `redirect` and `sustained_failure`. The engineer finds the destination in `items` by its `tdst_...` ID and reads `state.disabled.reason` to see who turned the destination off.